**I want to compare Claude on screenshots, voice memos and PDFs using my current OpenAI SDK test rig. Can all three go in?**

Only the screenshots. Claude's OpenAI SDK compatibility layer accepts images as `image_url` content parts in the `content` array of a `user` message. The `url` sub-field is fully supported, while `detail` is ignored, so setting it changes nothing. Voice memos sent as `input_audio` parts return a 400 error, and so do documents sent as `file` parts. Filter those cases out of the rig before the run so that those requests don't fail. For the PDFs, turn to the native Claude API, whose feature set includes PDF processing.